**Worker log says `something already exists at the memory store's path`. Safe to just delete the directory?**

Check one thing first: whether a worker is still running a session that uses that path. On self-hosted Claude Managed Agents (beta), this message has two possible causes. Another session on the same filesystem may be using the path, or an earlier session's worker was killed before teardown and left its directory there.

If a worker is still running such a session, leave the directory alone. That worker removes it when it finishes with the session.

If no worker is, delete the directory named in the log line. Any edits inside it that had not synced are lost. Then send a `user.interrupt` event to the idle session, which queues its work again so the next worker retries the mount.